**Who creates the scratch database, and who owns it?**

*Kubernetes, self-hosted Claude Managed Agents. I need a throwaway DB to test-load a backup. Which login, which owner?*

A database administrator creates it while connected to the `postgres` database:

```sql
CREATE DATABASE <database>_restored OWNER <role>;
```

Both placeholders come from your deployment's connection string, which names the database and the role. Look for it under `migrate.database.url` in the server values file, and fall back to `database.url` only when that first setting isn't set. The owner is therefore the role named in that connection string, and the new name is your current database name plus `_restored`. Use this database only for loading the backup, and never start a server on it.